A media company runs a headline-suggestion tool on Claude Platform on AWS and an archive-tagging tool on Claude Models on Google Cloud (Anthropic managed). One developer is asked to have both write their data to buckets the company owns, and she wants to know where to start for each.

The feature is customer-owned storage, part of Enterprise Frontier Safeguards (EFS), which is in beta. On both platforms, setup has the same outline: turn on Enterprise Frontier Safeguards for a workspace, then choose that workspace's storage and key. The storage is the bucket in your own cloud account, and the key encrypts it.

Each platform has its own guide: "Set up Enterprise Frontier Safeguards on Claude Platform on AWS" and "Set up Enterprise Frontier Safeguards on Claude Models on Google Cloud (Anthropic managed)." She follows the first for the headline workspace and the second for the tagging workspace.